No organization ended up with lower rate limits than it had before, and most organizations moved up to a higher tier. Anthropic reported this outcome for its update of June 26, 2026, in which Claude API rate limits were raised and the usage tiers were consolidated into three: Start, Build, and Scale.